**Switching from the standard to the offline package on Windows**

An organization that has deployed Claude Desktop in third-party inference mode (Claude Desktop on 3P) to Windows devices with the standard package may later want the offline package in its place. That swap has a preparatory step for administrators. Before the standard package is replaced, they should back up user data. This warning is given for Windows and applies to replacing the standard package with the offline one.